The Message Batches API lets Claude Opus 5 write up to 300k output tokens when the beta header below is sent. The synchronous Messages API limit for the model is 128K.

```
output-300k-2026-03-24
```

This capability is in beta. The header provides the same 300k batch ceiling on Claude Opus 5.5, Claude Sonnet 5.5, Claude Sonnet 5, Claude Haiku 5.5, Claude Opus 4.8, Claude Opus 4.7, Claude Opus 4.6, and Claude Sonnet 4.6.